A backend developer who has used a Ruby gem to call Claude for months wants to contribute for the first time, and she wonders which parts a person wrote and which a machine produced. The project is the Anthropic SDK for Ruby, the official Ruby SDK for the Claude API, published as the `anthropic` gem from the repository anthropics/anthropic-sdk-ruby.

Its contributor guide, CLAUDE.md, describes two layers. Much of the code is generated from the OpenAPI spec, the machine-readable description of the API. On top of that sit hand-written parts: the helpers under `lib/anthropic/helpers/**`, which cover streaming, tools, input schemas and platform clients, and also credentials, middleware and examples. If she wants to work on the streaming helpers or a platform client, `lib/anthropic/helpers/**` is the directory to open first.